# Code review: proxy variables in `managed-settings.json` for Claude Desktop on 3P

An administrator submitted this file as a device's first Claude Code managed settings. It sets the proxy for the agent, the Claude Code engine that Claude Desktop on 3P runs for sessions in the Claude and Code tabs.

```json
{
  "env": {
    "HTTPS_PROXY": "http://proxy.example.com:8080",
    "NO_PROXY": "example.corp,10.0.0.0/8,*"
  }
}
```

**`parentSettingsBehavior` is missing.** A device's first managed settings must include this key, or they can replace Claude Desktop's policy, including the sandbox. Had the device already had managed settings, the key should be left as it is.

**`example.corp` is too narrow.** The agent matches a bare hostname exactly, so `api.example.corp` would go to the proxy. A leading dot covers the domain and its subdomains. To exempt one port of one host, use `host:port`, which matches on that port only.

**`10.0.0.0/8` will not work.** CIDR ranges are unsupported, and IP addresses match literally.

**`*` is misplaced.** Inside a list it is not a wildcard. It disables the proxy entirely only when it is the whole value, which this file does not intend.

**The loopback entries need attention.** In Claude Desktop 1.44121.1 or later, precedence works per variable. A managed `HTTPS_PROXY` replaces the app's proxy and leaves the app's loopback `NO_PROXY` entries in place. A managed `NO_PROXY`, however, replaces the app's list, and the app appends its loopback entries to the managed value when it is also supplying the proxy. The revised file lists them explicitly.

```json
{
  "env": {
    "HTTPS_PROXY": "http://proxy.example.com:8080",
    "NO_PROXY": "localhost,127.0.0.1,::1,.example.corp"
  },
  "parentSettingsBehavior": "merge"
}
```